Re-ranking is a post-processing technique for retrieval pipelines, taught in the Claude Academy course on Claude with Google Cloud's Vertex AI. It adds one extra step after hybrid search, which is a search that queries both a vector index and a BM25 index and merges what they find. Without re-ranking, the merged results are returned directly. With it, those results pass through an LLM such as Claude, which reorders them intelligently. The added step can significantly improve retrieval accuracy.